Curious about how a tool can turn a short task description into polished instructions for an AI model, a computer science student preparing a class talk wants to know what is happening underneath.

Anthropic explained this when it announced the Console prompt generator on May 20, 2024. The generator is based on a long prompt that itself uses many of the techniques found in the templates it produces. Three features stand out:

- It contains numerous examples of task descriptions and prompt templates, to show Claude how to go from a description to a template.
- It encourages Claude to plan the template's structure before writing it, allowing time to collect its thoughts.
- It has a strong "spine" of XML tags that mark the beginning and end of each section to enhance legibility.

The student can read the original text, because Anthropic made the full prompt viewable in a Colab notebook.